Lena, a freelance backend developer, wants one particular Opus version for her coding work and a particular Haiku version defined next to it. She has been retyping a launch flag every morning and would like both choices to sit in her shell.

Claude Code on Google Cloud's Agent Platform (formerly Vertex AI) accepts both through environment variables that can be set together. `ANTHROPIC_MODEL` selects the primary model, and `ANTHROPIC_DEFAULT_HAIKU_MODEL` names the Haiku model. This pair chooses Opus 4.8 and Haiku 4.5 in Bash or Zsh:

```bash
export ANTHROPIC_MODEL='claude-opus-4-8'
export ANTHROPIC_DEFAULT_HAIKU_MODEL='claude-haiku-4-5@20251001'
```

The equivalent in PowerShell:

```powershell
$env:ANTHROPIC_MODEL = "claude-opus-4-8"
$env:ANTHROPIC_DEFAULT_HAIKU_MODEL = "claude-haiku-4-5@20251001"
```

Haiku may not be enabled in every project or region, so Lena should use a Haiku model ID that is available in her project.